**Our nightly background job has a huge system prompt. Should it pre-warm the Claude cache first?**

No, because nobody is watching that job's first response. Pre-warming, a `max_tokens: 0` request to the Claude API, means paying a cache-write charge now in exchange for lower time to first token on the next real request. The trade pays off only when all three conditions hold:

- First-request latency is visible to users, as in chat, voice or other interactive products. Background jobs don't qualify.
- The shared prefix is large enough that a cold write is noticeably slow.
- A moment exists before traffic to send the call: app startup, worker boot, post-deploy, or the start of a scheduled window.

Your job may meet the last two, but it fails the first.